Getting an answer back from a retry is a different question from whether the discount went through. With the Claude Messages API fallback credit beta, a retry sent in `best_effort` mode is served at the normal price when its token fails. To confirm the redemption, look for the status type `redeemed` in the retry's usage data:

```json
{
  "usage": {
    "fallback_credit": { "status": { "type": "redeemed" } }
  }
}
```

The path to check is `usage.fallback_credit`; the other usage fields are omitted above.